**Q: Typed `claude login` in my terminal and got told to use a different command. What's the right way to sign in and out of Claude Code from the shell?**

Use the `auth` subcommands:

```
claude auth login
claude auth logout
```

In Claude Code 2.1.345, released December 10, 2026, `claude login` and `claude logout` were changed to point you to `claude auth login` and `claude auth logout`. Before that change, typing the shorter forms started a session instead. The message you saw is therefore the intended behavior and not a fault in your install. If you have notes or scripts that use the short forms, switch them to the `claude auth` versions.